**Q: Do I mint a fresh ID for a retried Claude batch item, and where does the replacement model name go? Using Python.**

Reuse the ID. The retry request keeps the refused entry's `custom_id`, and the call to the new model goes under `params`, which holds `model`, `max_tokens` and `messages`:

```python
retries.append(
    {
        "custom_id": entry.custom_id,
        "params": {
            "model": "claude-opus-4-8",
            "max_tokens": 1024,
            "messages": [
                {"role": "user", "content": prompts[entry.custom_id]},
            ],
        },
    }
)
```

In this snippet, `entry` is a refused item from the first Claude Message Batch's results, `retries` is the list that becomes the second batch, and `prompts` is your own dict of prompt text keyed by `custom_id`. That dict is required because results don't include the original request. The settings in `params` must fit the model you name, here `claude-opus-4-8`.